Running Claude Code inside a terminal multiplexer can put a shortcut in competition with the multiplexer's own prefix key. Under GNU screen, the key that may clash is Ctrl+A. Under tmux it is Ctrl+B, and the way to get that keystroke to Claude Code is to press it two times. A separate conflict comes from Unix process suspension (SIGTSTP), which is tied to Ctrl+Z.